**The two RBAC Role source variants in the Claude API**

Two variants describe an RBAC Role's source in the Claude API's RBAC Roles reference: `RBACRoleSourceBuiltIn` and `RBACRoleSourceCustom`. The definition joins them with "or", so a value takes one form or the other:

```
RBACRoleSource = RBACRoleSourceBuiltIn or RBACRoleSourceCustom
```

The type that covers both alternatives is named `RBACRoleSource`.